An accessibility-fixing agent adds alt text and labels to several hundred HTML templates. Keeping every opened file in the conversation would overflow the context window, yet the closing report has to say which templates were changed and how.

Context editing combined with the memory tool fits this job. Tool result clearing (`clear_tool_uses_20250919`, beta header `context-management-2025-06-27`) removes old tool results as the conversation grows. The memory tool (`memory_20250818`) lets Claude write details to memory files and look them up after the results are cleared. While it edits the templates, Claude can keep a summary of the changes it has completed. Both features are enabled in the same request.

Near the clearing threshold, the API warns Claude to save important information. On Claude Opus 5.6 and Claude Sonnet 5.6 it sends no such warning, so the developer should test whether Claude saves what it needs in time.